On her first morning at an architecture firm, Hana signs in to Claude through Okta and reads "Account creation is blocked." Her friend at another company had a smooth login but ended up in a free personal account with no sign of his employer.

Both outcomes can come from an Okta SSO/SCIM email mismatch, which affects Claude Enterprise plans and Console organizations using SCIM provisioning. Single sign-on (SSO) authentication succeeds, but Claude cannot locate a provisioned account with a matching email.

What happens next depends on one setting. Where organization creation is restricted, which is the recommended setup, the person is blocked entirely and sees Hana's message. Where it isn't restricted, the person bypasses the organization and creates or lands on a free personal account instead of the provisioned seat. In either case, an administrator should compare the email field in Okta's Provisioning → To App and Sign On tabs.